A library's catalog bot receives Claude's request to search for a book. The developer runs the search and is tempted to paste the result into a fresh conversation as ordinary text.

The Claude Messages API has a set sequence for client tools, the functions your code runs. Extract `name`, `id` and `input` from each `tool_use` block and run the matching tool. Then send a new request adding two messages: an `assistant` message with the response's `content` unchanged, and a `user` message with a `tool_result` for each `tool_use` block. In Python, where `run_tool` is your own dispatcher returning text:

```python
def continue_turn(client, messages, tools, response, run_tool):
    results = [
        {"type": "tool_result", "tool_use_id": b.id,
         "content": run_tool(b.name, b.input)}
        for b in response.content
        if b.type == "tool_use"
    ]
    messages.append({"role": "assistant", "content": response.content})
    messages.append({"role": "user", "content": results})
    return client.messages.create(
        model="claude-opus-5-6",
        max_tokens=1024,
        tools=tools,
        messages=messages,
    )
```

Keeping `content` unchanged also returns any `thinking` blocks as they came.